A message sent over the Model Context Protocol (MCP) might omit `method`, omit `jsonrpc`, or carry either field with the wrong type. Such a message breaks the JSON-RPC 2.0 rules for how a request is built, so it does not count as a valid request object. Under MCP specification version 2026-07-28, the answer to this kind of structural failure is error code -32600, and the schema's name for that error is `InvalidRequestError`.